The keys `permissions.deny`, `disableBypassPermissionsMode` and `allowManagedPermissionRulesOnly` can be combined in Claude Code server-managed settings (Claude for Teams and Claude for Enterprise). The first enforces a deny list, the second turns off `bypassPermissions` mode, and the third limits which permission rules from developers' settings apply.

```json
{
  "permissions": {
    "deny": [
      "Bash(curl *)",
      "Read(./.env)",
      "Read(./.env.*)",
      "Read(./secrets/**)"
    ],
    "disableBypassPermissionsMode": "disable"
  },
  "allowManagedPermissionRulesOnly": true
}
```

The deny list has limits. `Bash(curl *)` misses `sh -c 'curl …'`, and with only these `Read` rules, scripts and MCP servers can still open the denied files.